A platform administrator runs a proxy that starts one backend process for each connected client and sends follow-up traffic to that same process. He has scheduled an afternoon to adapt it, assuming a quick search-and-replace will do.

SEP-2567 (created 2026-03-11, status Final), which removes sessions and the `Mcp-Session-Id` header from the Model Context Protocol (MCP), indicates that he should plan for more. In its automated survey of 1000 randomly sampled open source MCP server repos, 0.7% used the session ID for proxy or gateway sticky routing. The share is small, but gateways that spawn one upstream per session are the hardest-hit category. A gateway that routes by `Mcp-Session-Id` loses its routing key, and the proposal says this category needs a designed replacement rather than a mechanical edit. He should treat it as design work and check the current MCP specification for authoritative requirements.